An A/B test at a board-game rules assistant compares Claude Fable 5.2 with Claude Opus 5.6. Both arms rule on a tricky edge case at `high` effort and then switch to `low` for recaps, so the host must allow that switch for both models.

The switch is per-message effort, in beta on the Messages API: add `{"role": "system", "content": [], "output_config": {"effort": "low"}}` to `messages` and send the beta value `mid-conversation-output-config-2026-07-01`. Fable 5.2 and Opus 5.6 have identical coverage for it: the Claude API, Claude Models on Google Cloud (Anthropic managed and Google managed), Microsoft Foundry (hosted on Anthropic), Amazon Bedrock (`bedrock-runtime`, where the value goes in the body's `anthropic_beta` array) and Claude Platform on AWS.

Two hosts list neither model: the other Amazon Bedrock offering and Microsoft Foundry (hosted on Azure).